Beekeepers using a hive-logging app want Claude to pull up past inspections. The developer has the lookup function working but is unsure how to tell Claude what arguments it takes, or under which key they go.

A user-defined tool in the Claude API has three required parts: a `name`, a `description`, and a JSON Schema for the inputs stored under `input_schema`. That schema is an object with `"type": "object"`, a `properties` map holding one entry per parameter, and a `required` array that lists the mandatory ones.

```json
{
  "name": "get_inspections",
  "description": "Call this when the user asks about past inspections of a hive",
  "input_schema": {
    "type": "object",
    "properties": {
      "hive_id": {"type": "string", "description": "Label on the hive, e.g., H-12"}
    },
    "required": ["hive_id"]
  }
}
```

This raw format serves the manual approach. With the Tool Runner (beta) in Python, TypeScript, Java, Go or Ruby, the schema is generated from code.